The canva-creator skill, part of Anthropic's Small Business plugin in the anthropics/knowledge-work-plugins repository, tells Claude to generate Canva designs in parallel rather than one at a time. Its prescribed order has five steps: fire all designs in the current batch at once, poll all jobs concurrently, export each design once all jobs complete, verify the designs visually, and only then present them to the owner. The skill's gotchas file, a list of common failure modes, marks the opposite pattern as bad: generating one design, waiting, showing it, and repeating for 8 designs while the "Owner watches a slow drip for 10 minutes."